**Finding out why a background session's delete was refused**

Someone whose session delete fails in Claude Code's agent view (`claude agents`, in research preview) needs to know what blocked the worktree's removal. Before v2.1.268, hook error output was visible only in the debug log, because the row carried nothing beyond git's error or the text `worktree could not be removed (WorktreeRemove hook failed)`. From v2.1.268, the message stated the cause directly. When the user's `WorktreeRemove` hook was responsible, that included the way the hook ended and the beginning of what it wrote to stderr.